`skill-manager` is a reference skill in the legal-builder-hub plugin of Anthropic's claude-for-legal GitHub repository. It holds the detailed workflows for uninstalling, disabling and re-enabling skills. The plugin's `disable` skill depends on it: `/disable` runs the `disable` workflow from `skill-manager` against whichever skill the user names, and it instructs Claude to load `skill-manager` before doing substantive work.